The analyzer used each round of `/claude-api hillclimb` reads a Claude-powered app's eval failures and selects the single behavior that most often costs the grade. That makes it worst-bucket-first, a bucket being a group of related failures. Buckets worth only one or two cases never reach the front of the queue. This long tail comes into view only through categorization, a round spent sorting every remaining train-split failure by root cause.